# Who authorizes a marketplace-level headersHelper in Claude Code

A `headersHelper` is a command that prints the HTTP headers Claude Code sends with plugin marketplace requests, and it requires v2.1.238 or later. One place to set it is the marketplace's `url` source, the record of the URL from which the marketplace was registered. That declaration lives in a settings file, for example in an `extraKnownMarketplaces` entry, and not in the catalog that the marketplace publishes. For this reason Claude Code shows no acceptance prompt for it on each install or update. The kind of settings file holding the declaration determines when the command runs.

User settings, a file passed with `--settings`, and a managed settings file on the machine form the first group. A command declared in any of them runs without a question, even during a background marketplace refresh.

A project's `.claude/settings.json` and `.claude/settings.local.json` form the second group. Their command waits until the user accepts the workspace trust dialog for that very folder. Trust given to a parent folder doesn't carry down, and starting a `-p` or SDK session isn't treated as acceptance.

Server-managed settings are the third case. In an interactive session where Claude Code asks for approval, the command runs only once the user has approved the delivered settings. In a session where Claude Code skips that dialog, the command runs without asking.

An inline plugin entry, a plugin entry written in one of these settings files, faces two checks when it sets `headersHelper`. It needs the same folder trust or settings approval that a marketplace-level command in that file would need, and each install or update of the plugin also follows the ordinary acceptance rules for an entry's command.